*"Rounding, right? My Claude Managed Agents session costs more than its threads combined, and I figure that's just cents being rounded."*

Rounding is one of two causes. Every `list_cost` figure, whether it belongs to a thread or to the session, is rounded independently, so adding the rounded thread values can land on a different number than the rounded session value. The second cause is that the session figure includes something extra: session running time. A gap can therefore remain even after you allow for rounding. When you need the real total, trust the session figure, found on the session object's `usage` field or in the `session.usage` event, because that one is authoritative.